**Questions from a team building a contract-drafting assistant on Claude Opus 5.6**

Claude Opus 5.6 has preserved thinking: on the Claude API, changing the system prompt, the tools or an earlier message can invalidate the thinking that came afterward. A request with such a change fails the prefix check and can get a 400 error.

*Our template files sit behind signed links that expire during long sessions. Will a new link break the conversation?*

No. The API fetches a file that you send by URL and compares the bytes it received. A newly signed link to the same template yields the same bytes, so swapping it in for the expired one is fine. This holds only while the file behind the link stays the same.

*We replace the first forty turns with our own summary and keep the last three word for word. The kept turns are untouched, so why does the check fail?*

The thinking in those three turns was produced after messages that your summary removed. With those messages gone, that thinking no longer passes the prefix check. Simply cutting the old turns, with no summary in their place, has the same result.

*What are our options?*

There are two. Your code can take the thinking out of the turns you kept, or the request can send `"drop_block"`, a setting that depends on `thinking.block_binding` and the beta `thinking-binding-controls-2026-08-01` in the `anthropic-beta` header.

*Would Claude then lose the clauses it drafted in those turns?*

It would not. Under either option Claude Opus 5.6 still reads each kept turn, only without the thinking that went with it.